A video production studio has bought Macs over many years. The edit suites have newer machines with Apple's own chips, while reception and accounting still use older ones with Intel processors. Dev, who looks after the equipment, has started a spreadsheet sorting every computer by chip so he can hand out the right version of the Claude app to each.

He does not need to split the fleet. The Universal build of Claude Desktop for macOS is compatible with both Intel and Apple Silicon machines and supports all Mac hardware. One build covers the edit suites and the front desk alike.

If the studio is on a Team or Enterprise plan, Dev can deploy it centrally as an administrator by uploading the PKG installer to a device management tool (Jamf, Kandji or Microsoft Intune) and sending it to the target Macs.